**setManualFiatValue**

`setManualFiatValue` is the TRES mutation that the `tres-invoice-bill-matching` skill, in the TRES Finance plugin for Claude Code, uses to align a transaction's fiat value, setting it to the `origAmount` of the matched invoice or bill. The skill marks this mutation's arguments as ones to verify at runtime, and it forbids running the mutation without a clear yes from the user. The form given in the skill is:

```graphql
mutation AlignFiat($id: String!, $newFiatValue: String!, $currency: String) {
  setManualFiatValue(id: $id, newFiatValue: $newFiatValue, currency: $currency) { success }
}
```